**When nobody knows which agent configuration is live**

At a veterinary clinic chain, three developers have each adjusted the appointment assistant's Claude Managed Agents setup from their own terminals, and Git shows none of it. They want every change to pass through a pull request.

The recommended approach is `ant apply`, a command of the Anthropic CLI (`ant`). Each agent, environment, memory store, vault or deployment becomes one file in the repository, and each skill becomes one directory. The command prints a plan, creates or updates what differs on the Claude API, and records each resource's ID in `claude-lock.json`.

Check the installed version first. `ant apply` needs `ant` 2.18.0 or later, since earlier versions can refuse to apply some agents and deployments.

```sh
ant --version
ant apply agents/summarizer.md environments/cloud.yaml
```